A researcher who runs interview sessions through a custom Linux app wants a written record of each conversation, a way to tell which person said which line, and some analysis of the sound itself. She needs to know what to collect from the session first.

The partner-built Zoom plugin for Claude, published in Anthropic's knowledge-work-plugins GitHub repository, covers this case in its Linux Video SDK example titled "Raw Audio Capture (Linux)". The example says to use raw audio capture when an integration needs transcription, diarization (separating speech by speaker) or audio analytics, which matches her three goals.

It presents the pattern as a minimal starting point for audio capture and downstream analysis, meaning the processing that happens after the audio is captured. The file sits at `partner-built/zoom-plugin/skills/video-sdk/linux/examples/raw-audio-capture.md`.